**Q: Where do the company logos on the funding-digest slide come from, and what happens when one isn't available?**

According to the funding-digest skill in the partner-built S&P Global plugin (anthropics/financial-services repository), the `simple-icons` npm package provides about 43% coverage for typical deal flow companies. The remaining companies get a fallback icon based on the company's initial, generated with `sharp`. Claude is told to keep the icon style consistent and not mix random approaches. If `simple-icons` or `sharp` fail to install, the skill falls back to initials drawn as shapes in pptxgenjs, the library that builds the slide. These are a gray ellipse with white text overlaid, and they require no external dependencies.